One thread of a workflow run can be waiting on your client while the Claude Managed Agents (beta) session as a whole still shows `running`. A workflow run is the execution of a multi-agent program that the agent wrote, and each of its agents has its own thread. Because the session status may not change when a thread needs a custom tool, an idle is not the signal to respond. The signal is the call itself, delivered on the event stream as `agent.custom_tool_use`, and it should be handled as soon as it appears.